**I figured that after installing the JFrog plugin I'd have to learn a special command syntax to make Claude Code use it. Is that how it works?**

It isn't. Once the JFrog plugin is installed and authenticated, you talk to Claude Code in natural language as usual, and relevant requests are routed through JFrog for action. Both conditions apply: the plugin has to be installed, and it has to be authenticated. A request can then be an ordinary sentence, such as the sample prompt "Show me curation audit events from the last 7 days" from the plugin's marketplace listing.